After a rebrand, a furniture retailer moved its staff to a new email domain. Its list of approved security editors for the Claude organization was made of email addresses, and now the matches depend on whether a record dates from before or after the move.

In a Compliance API Activity Feed activity, `actor.email_address` is the address the person had when the activity was recorded. An allowlist of people who manage Security posture attestations should be keyed on `actor.user_id` instead. The retailer stores those `user_id` values in its security information and event management (SIEM) system as a list called `allowed_user_ids` and uses this pseudocode rule:

```sql
type == "org_security_control_attestation_updated"
AND actor.type != "system_actor"
AND NOT (actor.type == "user_actor" AND actor.user_id IN allowed_user_ids)
```